**Questions and answers: Moni at Lotte Homeshopping**

**Who is Lotte Homeshopping?**
It is a major Korean home shopping operator, profiled in Anthropic's "The Enterprise AI Transformation Guide for Retail". Its business requires rigorous quality assurance (QA) across thousands of products from diverse partner suppliers.

**What was delaying its product launches?**
The guide names two causes. Communication between QA teams and product partners had become a bottleneck. Verifying test reports, documentation and regulatory compliance requirements also took a great deal of time, and those requirements include KC certification for the Korean market.

**What is Moni?**
Moni is the AI assistant that Lotte Homeshopping deployed for its partner suppliers. It is powered by Claude through Sendbird and is available around the clock.

**Which tasks does Moni handle?**
It takes QA inquiries, validates test documentation and guides partners through regulatory requirements, giving consistent responses across all interactions.

**How does this change things for a supplier?**
According to the guide, a partner with a compliance or documentation question gets immediate assistance instead of waiting for business hours or navigating complex internal processes.

**What results does Anthropic's guide report?**
QA delays fell by 30-40%. Product launch timelines were reduced across categories. Partners have 24/7 support, and satisfaction scores increased.